Amara, a backend developer, keeps a hand-written registry of dashboards in her fork of the Claude Agent SDK email agent demo. Every new data type means editing that list and restarting the server.

The demo's UI State and Components Specification plans a different arrangement. It is an undated TypeScript proposal, and its checklist items are all unchecked, so Amara can use it as a blueprint. For UI state, the persistent data behind the interface, the checklist plans:

- a `UIStateManager` class with get/set operations
- file-based discovery of templates in `ui-states/`
- hot reload for those UI state templates
- GET and PUT HTTP endpoints for UI state

For the React components that display the state, it plans a `ComponentManager` class with file-based discovery in `components/`. Following this layout, Amara would put each state template in `ui-states/` and each component in `components/` in place of registry entries.